**`HOST` and `CLIENT_PORT` (MCP Inspector web backend)**

`HOST` sets the address that the MCP Inspector web backend binds to, and it defaults to `127.0.0.1`. `CLIENT_PORT` sets the web UI port, with `6274` as its default. A wildcard host, meaning `0.0.0.0`, `::`, or any equivalent spelling, additionally requires the opt-in variable `DANGEROUSLY_BIND_ALL_INTERFACES`. That opt-in must never be combined with `DANGEROUSLY_OMIT_AUTH`, which disables the `/api/*` token check, because anyone who can reach the backend can drive it.

```bash
HOST=127.0.0.1 CLIENT_PORT=6274 mcp-inspector --web
```